**Our older service sends `files-api-2025-04-14` and only sometimes gets an expiry field back from Claude's Files API. Is that a bug, and does the newer PHP call behave differently?**

It isn't a bug. Requests that send the `files-api-2025-04-14` beta header get the expiry field back only when the file has an expiry set. The Files API is now out of beta, and with `$client->files` and no beta header (Anthropic PHP SDK 0.43.0 or later), the file's `expiresAt` property is `null` when the file has no expiry. An expiry exists only if you set one, using `expiresInSeconds` at upload. Code that prints the value should allow for `null`:

```php
echo $file->expiresAt?->format(DATE_ATOM), "\n";
```

Older code can be migrated off the beta header to get this behavior.